**Q: Before I book time with our Google Cloud admins to go over org policies, is there anything I should verify on the Claude Platform side for EFS storage?**

Check two places in the Claude Console. First, open the Programs page: if your organization has access to Enterprise Frontier Safeguards (EFS, in beta), it appears there with a **Configure** button. Second, open the Data retention page with **Organization** selected at the top, find **Connect storage**, and confirm that you can select **Google Cloud Storage**.

If **Google Cloud Storage** can't be selected, hold off on that meeting. Contact your Anthropic account team before you start checking your Google Cloud organization policies, which is part 1 of the setup. These checks apply on Claude Platform.